# How a self-hosted Agent Proxy deployment fits together

Claude Code's self-hosted Agent Proxy, currently in public beta, sits between your self-hosted runners (the VMs or pods that run your environment's sessions) and the outside world. You install it on a Linux VM of its own or in a Kubernetes pod, then point the runners at it. From then on, sessions reach their allowed hosts through the proxy, and the proxy carries the runners' Anthropic API calls.

**The proxy.** Nothing else shares its VM or pod, and it runs under a non-root account. A finished installation passes `doctor`, with one exception: in a pod, the update-host line isn't expected to pass. The Agent Proxy key exists only where the proxy reads it, and the certificate authorities (CAs) you created for the proxy are used by the proxy alone.

**The runners.** Each one knows the proxy's address, trusts its CAs, runs as a non-root user, and reaches only what the runner egress rule permits. Any identity a session can use, including a runner's cloud identity and its Kubernetes service account, must hold none of the rights ruled out for protecting the proxy's VM and disk.

**The bundles.** Claude Tag bundles say which hosts sessions may use. They have to apply to your runners' sessions, allow the hosts those sessions need, and carry a credential for any host that requires a sign-in. Claude Tag must be set up and turned on so that the **Bundles** tab appears, and saving a bundle takes an Owner or a Claude Tag admin.

**The sessions.** While the proxy is stopped, sessions don't start. The exception is a runner that sets `SELF_HOSTED_RUNNER_SKIP_AGENT_PROXY_CHECK=1`.